**Q: I assumed Newfront's 60% saving on documents came at some cost to accuracy. Did it?**

Not according to Anthropic's Newfront case study, which reports that cost fell and accuracy rose together. It says that processing loss run documents, complex insurance documents that come in inconsistent PDF formats, now costs 60% less, with higher accuracy rates. The saving came from automating that work with Claude on Newfront's insurance management platform, where AI extracts structured data from the PDFs. The 60% figure refers to document processing costs specifically, and the case study's headline describes it as "60% cost savings in document processing through automation."